The Video SDK Linux 5-Minute Preflight Runbook is a checklist file in the Zoom plugin, a partner-built Claude plugin in Anthropic's knowledge-work-plugins GitHub repository. Within the plugin it sits at `skills/video-sdk/linux/RUNBOOK.md`. Its stated use is before deep debugging of a Zoom Video SDK integration on Linux. The runbook describes itself as an operational convention that is recommended, not as a required skill file, and it names `SKILL.md` as the entrypoint of the skill.